Setting a password and requiring reader names are two ways to protect a document shared as a link. A separate need is revising that document once it is live, which can be done by editing it inside Claude so that the update is pushed instantly. Both the protection options and the live editing appear in the Claude marketplace listing for the Docfarm plugin.